**Our 429 handler for schema compilation never fires on Bedrock**

*On the Claude API we catch the 429 `rate_limit_error` with code `schema_compilation_rate_limit_exceeded` for structured outputs. After moving to Amazon Bedrock we see 529s. Does the status code vary by platform?*

Yes. When your organization uses up its share of compile time for JSON output schemas, Amazon Bedrock and Claude Models on Google Cloud (Google managed) return a 529 error in place of that 429. Compile time is what the API spends compiling a schema before Claude runs.

A handler that matches only the 429 will miss this case on those two platforms, so cover 529 as well. The cause is unchanged, and so is the response: retry later, or send fewer different schemas.